A marketing agency is bringing on twelve account managers next month. Its operations lead has drafted a checklist asking each new hire to open Claude and sign in to the agency's project tracker by hand, and she expects half of them to skip it.

Enterprise-managed auth removes that checklist item. It is an authorization and authentication model for connectors in Claude, which link Claude to an organization's apps, and it is available on Team and Enterprise plans. An admin authorizes a connector once for the whole organization, so nobody has to authenticate it individually. Team members inherit access automatically the first time they log in. The admin starts in Organization settings > Connectors, selects the connector, and clicks "Set up" next to Managed authorization on the Configuration tab.